A university runs several scheduled workers that fetch recent activity for its departments from Anthropic's Compliance API. Each department has its own key, and each worker caps itself at 300 requests a minute. When the schedules overlap, they get 429 responses.

Separate keys don't bring separate allowances. The limit is 600 requests per minute for each parent organization, shared across Compliance Access Keys, the Admin API keys of all linked organizations, and every `/v1/compliance/*` endpoint. An integration that polls the Activity Feed on a schedule needs to keep its aggregate rate, summed over all keys, linked organizations and concurrent workers, below that shared limit.

The university should divide one budget among its workers. Each worker should also read the `anthropic-ratelimit-requests-remaining` response header, which gives the budget left in the current window, and slow down before it reaches zero.